Shoppers on a furniture store's help chat kept staring at an empty window while the assistant looked up their orders, and the support lead worried that the pauses felt awkward. Anthropic addressed this kind of delay when it made tool use generally available for the Claude 3 models on May 30, 2024. Tool use lets Claude interact with external tools and APIs, and Anthropic built in tool use with streaming as one of the features for customizing the end-user experience. According to Anthropic, it reduces wait times to create more engaging interactions. Streaming enables real-time responses in applications like customer support chatbots, which Anthropic said makes for smoother, more natural conversations. The support lead could ask her developers to use streaming together with the order lookup tool.